**Doesn't "can't be replaced" mean our Claude key can never be rotated?**

*We rotate keys as a matter of habit. Someone told me an attached key is permanent, so I crossed rotation off the list.*

Put it back on. With customer-managed encryption keys (CMEK), the key lives in your own AWS KMS, Google Cloud KMS, or Azure Key Vault and stays under your control while Anthropic uses it to encrypt certain data at rest. That control lets you do three things: rotate the key, audit its use, and remove Anthropic's access to it. The permanent part is the attachment: you can't remove the attached key or substitute a different one. Be careful with deletion too, as Anthropic can't recover data protected by a deleted key.